A homework helper is meant to read only articles and worksheets. Its developer notices that some links to other file formats fail with an error, and she considers treating that failure as her filter against unwanted file types.

The error is `unsupported_content_type`, returned by the web fetch tool in the Claude Messages API when the content at a URL is of a type the tool does not support. Text, HTML and PDF are supported. That set can expand without notice, so a format rejected today may be fetched successfully later. For that reason the error should not be relied on to block other content types.

Her app should handle the code as a failure to report to the student. It arrives in an HTTP 200 response, inside a `web_fetch_tool_result` block with this content:

```json
{
  "type": "web_fetch_tool_result_error",
  "error_code": "unsupported_content_type"
}
```